**Letting a Claude Agent SDK agent search the web**

An agent that reads local files may also need to look something up online. In the Claude Agent SDK, you add that capability through the list of allowed (pre-approved) tools, and the name to include is `WebSearch`. The TypeScript `options` object passed to `query` looks like this:

```typescript
options: {
  allowedTools: ["Read", "Glob", "WebSearch"],
  permissionMode: "acceptEdits"
}
```

The Python form is:

```python
options = ClaudeAgentOptions(allowed_tools=["Read", "Glob", "WebSearch"], permission_mode="acceptEdits")
```

Allowed tools are approvals, not limits, so unlisted tools remain callable subject to your permission mode.